**`--web` compared with `--transport http` in `claude mcp add`**

`claude mcp add --web` stores a remote MCP server as a connector on your claude.ai account and leaves your Claude Code configuration exactly as it was. `claude mcp add --transport http` writes the server into the Claude Code configuration instead. The `--transport http` form is also the one to use for setting a scope, headers, or OAuth options. The `--web` form needs a claude.ai login and Claude Code v2.1.330 or later (Pro, Max, Ultra) or v2.1.332 or later (Team, Enterprise).